**My report export takes longer than the timeout. Do I have to drop the tool?**

We've got a connector for Claude, and the export tool can run past the 240 seconds that claude.ai allows per call. I'd hate to cut it, since it's the feature customers ask for most.

**Answer:** You can keep it. When a tool on an MCP (Model Context Protocol) server starts a job that can outlast Claude's tool call timeout, such as a report export, the server can use MCP tasks: it accepts the job and reports the result later. Before relying on this, check where a connector call can become a task. Anthropic's page "MCP tasks in cloud sessions and claude.ai chats" lists those places, and "MCP tasks for server authors" explains how to build it.